**SFTP is definitely enabled on our host, yet Claude Desktop's SSH session says previews and attachments are off and asks me to "let SFTP reach your home folder". What does it want?**

Having SFTP enabled isn't sufficient here: Claude Desktop needs SFTP and the login shell to agree on where the home directory is. When the notice in an SSH remote session includes "let SFTP reach your home folder", configure the host's SSH server so that SFTP sees the user's home directory at the same path that the login shell sees. After you change the server, the user should quit Claude Desktop, open it again, and start a new session to bring back image and document previews, file attachments, the Changes pane, and copied plugins.